For a used-car appraisal tool, the plan calls for a lead agent that weighs a trade-in's value and a cheaper helper that only looks up comparable listings. The developer worries that the helper will be stuck with the lead's model, its long instructions and its whole toolbox.

Claude Managed Agents (beta) keeps the two apart inside a multiagent session, where a coordinator agent delegates to subagents. Every agent runs in a thread: a context-isolated event stream with its own conversation history. The model, system prompt, tools, MCP servers and skills in a thread come from the config of the agent running there.

The developer therefore creates the lead on `claude-opus-5-6` and defines the helper as a second agent on Claude Haiku 5.5, with a narrow `system` prompt and only the tools it needs. The container and filesystem are still shared between them.